**Q: I'm the one configuring Claude for our Slack workspace. Can I hook other things up to it, and what's the term I should search for?**

The term is "connections." Claude Tag, the product that brings Claude into a team's Slack workspace, lets you add connections to it. The instructions are on claude.com under the title "Add connections," which belongs to the Claude Tag reference material along with "Set up Claude Tag," "Set a spend limit," and "Security and data handling." Since you are handling configuration, those four pages are the Claude Tag references on claude.com that are most relevant to your role.